Every Plugins API request needs a credential with a suitable scope: `write:plugins` for `POST` and `DELETE` calls such as changing the served version, or `read:plugins` for `GET` calls such as downloading a version's files, with additional scopes accepted on some endpoints. That credential is an Enterprise Admin API key, and the API is limited to Claude Enterprise organizations without HIPAA readiness enabled. An engineer who needs such a key gets it from the person who creates scoped keys for the organization, its primary owner.